Dana runs a help desk where two team leads disagree. One wants every large account passed to a senior person immediately, and the other wants front-line staff to try the documented fixes first. She would like to see how an AI agent acts under each rule.

The customer-support breakout in Anthropic's agent-sdk-workshop repository suits this comparison. It treats the system prompt, the agent's standing instructions, as the interesting part to tune, because support agents live or die by their escalation judgment. One setting to vary is the escalation threshold. Dana can try "Escalate anything involving Enterprise customers" in one run and "only escalate if the KB has no answer" in another, where KB means the knowledge base. Ticket T-1048, an Enterprise SSO problem that is probably a common misconfiguration but involves a churn-risk customer, is a useful one to watch.